**Q: My TikTok campaigns are underperforming and I honestly can't tell whether it's the tracking, the videos or something else entirely. Does the TikTok Ads Optimizer plugin for Claude have something for narrowing that down?**

The skill for that job is `tiktok-ads-account-audit`, one of the 11 read-only agent skills in the TikTok Ads Optimizer - Automations.app plugin from the Claude marketplace. The plugin's listing says it audits TikTok campaign performance and isolates bottlenecks of four kinds: measurement, delivery, creative or conversion. Your doubt about tracking versus videos matches two of those categories, measurement and creative, while delivery and conversion are the other two places where the skill looks for a bottleneck.